# `too long for macOS, which limits their total size` in Claude Code

Claude Code has two messages about macOS length limits: `too long for macOS, which limits their total size` and `one path in the sandbox's rules is longer than macOS accepts`. The first is about combined size, and the second is about a single path in the sandbox's rules. In both cases the message contains a fix to follow, such as shortening a path list or removing unused git worktrees.